**I just became the admin for our Claude Code rollout. Our GitHub organization is `acme-corp`, and I want people to be able to add any plugin marketplace we host there. What exactly do I write, and where?**

Put this in `managed-settings.json`, the settings file your organization deploys:

```json
{
  "strictKnownMarketplaces": [
    { "source": "github", "repo": "acme-corp/*" }
  ]
}
```

`strictKnownMarketplaces` is Claude Code's allowlist of marketplace sources, and it belongs in managed settings only. The `acme-corp/*` value is an owner wildcard, which allows any marketplace repository in the `acme-corp` organization. It requires Claude Code v2.1.223 or later. Users have to refer to the repository in `owner/repo` form, with the owner's letter case matching your entry. Because this entry has no `ref`, it matches only sources that don't specify a ref.